**Authenticating a Bedrock session listing with AWS credentials**

To authenticate a curl request that lists Claude Managed Agents sessions on Amazon Bedrock (beta), Anthropic's example signs it with an AWS access key ID and secret access key. The signature is scoped to a region and to the service named `bedrock`. The key pair is handed to curl through `--user`, separated by a colon, and the region and service go into the AWS Signature Version 4 flag, `--aws-sigv4`:

```bash
--user "$AWS_ACCESS_KEY_ID:$AWS_SECRET_ACCESS_KEY" \
--aws-sigv4 "aws:amz:$AWS_REGION:bedrock"
```

These two options sign the List Sessions (Amazon Bedrock) call to `/anthropic/v1/sessions`.